Checking how many Zoom Video SDK participant-minutes have accumulated so far this month means keeping only the usage records whose session began on or after day one of the month. In the Zoom plugin's webhook tracking sample (anthropics/knowledge-work-plugins), the reply carries four fields: `period`, `totalSessions`, `totalParticipantMinutes` and `records`. The filter below belongs to the route that serves it, `GET /usage/current-month`.

```javascript
const startOfMonth = new Date(now.getFullYear(), now.getMonth(), 1);

const monthlyRecords = usageRecords.filter(r => 
  new Date(r.startTime) >= startOfMonth
);
```